**Filling in the network team's request form**

Before anything new is deployed, the network team at a ski resort wants a form completed: which destinations, which ports, and whether traffic passes through the company's outgoing proxy. The developer is connecting Claude to a lift-maintenance MCP server on the resort's private network.

He plans to use an MCP tunnel in Claude Enterprise, and its network requirements cover those three subjects: hostnames, ports, and forward proxy settings. He takes the entries for the form from the Network requirements reference for Claude Enterprise MCP tunnels.

OAuth sign-in adds reachability rules of its own. A member's browser calls the authorization endpoint, which must be public or on a corporate network that the device is on. Claude calls the metadata, the token endpoint, and any dynamic client registration endpoint, and each must be public or on a tunnel hostname such as `auth.abc123.tunnel.anthropic.com`.